Teams used to adding people to workspaces and picking a workspace role for each one work differently on Claude Models on Google Cloud (Anthropic managed) and on Claude Platform on AWS. Member and role assignment isn't part of the process there, not even through the Claude Console. The question of who may call the API in a given workspace is answered by the cloud provider's identity and access management (IAM).